# Where Claude's Fallback With Fast Mode Is Available

Fallback sends a request that one Claude model refused to another model. When the original request used fast mode (`speed: "fast"`), the developer also decides how fast the second attempt runs.

The combination is listed as stable on seven platforms: the Claude API, Amazon Bedrock, Amazon Bedrock (bedrock-runtime), Claude Platform on AWS, Claude Models on Google Cloud (Anthropic managed), Claude Models on Google Cloud (Google managed), and Microsoft Foundry. Twelve models are listed as supported:

- Fable: `claude-fable-5-2`, `claude-fable-5-1`, `claude-fable-5`
- Mythos: `claude-mythos-5-2`, `claude-mythos-5-1`, `claude-mythos-5`
- Opus: `claude-opus-5-6`, `claude-opus-5-5`, `claude-opus-5`
- Sonnet: `claude-sonnet-5-6`, `claude-sonnet-5-5`
- Haiku: `claude-haiku-5-5`

Three methods exist, and each reaches standard speed differently. Server-side fallback, which the API performs, takes `speed: "standard"` on the fallback entry, or `null` with the `server-side-fallback-2026-07-01` beta. Client-side fallback, which the SDK's middleware performs, needs `null` on each entry and not `"standard"`. A retry written in your own code simply deletes `speed`.

Two platforms add a rule for client-side fallback and for your own retry. On Claude Models on Google Cloud (Google managed), fast mode has no need for the `fast-mode-2026-02-01` beta, and sending it is harmful: a standard-speed request that includes it gets a 400 error, and the middleware would repeat the beta on its retry. Microsoft Foundry gives fast mode its own model IDs, so every fallback there names a deployment of a different model, without `-fast`.